Prefilled issuer URL patterns and match fields save typing when a workload's JWTs come from Kubernetes, Microsoft Entra ID, Google Cloud, AWS, or GitHub Actions. The match fields offered are the ones that the selected provider's tokens support. This help comes from the provider tiles in the Connect workload wizard, the Claude Console flow for configuring Workload Identity Federation. Any other standards-compliant provider, Okta and SPIFFE among them, goes through the option named **Custom OIDC**.